**The six meal plan guidelines**

The `Guidelines:` list added to the athlete meal planning prompt in the Claude with Google Cloud's Vertex AI course tells Claude which qualities the one-day plan should have. It contains six numbered items:

```
Guidelines:
1. Include accurate daily calorie amount
2. Show protein, fat, and carb amounts
3. Specify when to eat each meal
4. Use only foods that fit restrictions
5. List all portion sizes in grams
6. Keep budget-friendly if mentioned
```

The sixth item is conditional, applying when a budget is mentioned.